**Q: Someone told me Claude 3.5 Sonnet spotted bugs in Graphite's test data that Graphite's own team had missed. True?**

That's true, by Graphite's account in Anthropic's case study. The release of Claude 3.5 Sonnet marked a decisive breakthrough for the AI code reviewer built by Graphite, a developer platform. Lead AI Engineer Alyssa Baum said: "Not only did our eval performance skyrocket, but it identified bugs in our test dataset that we hadn't even realized were bugs." An eval, short for evaluation, is a test of a model's performance, and Graphite's framework used 500 pull requests. The team also confirmed Claude's superior performance through A/B testing.